**Q: My understanding is that the Vaisala Xweather plugin for Claude is aimed at operational decisions, not just a casual "will it rain" check. Have I got that right?**

Yes, that matches how the plugin is presented. The Claude marketplace listing for Vaisala Xweather says it is designed to support operational decisions based on observed and forecast conditions. Two kinds of input sit behind that claim: observed weather, meaning what has been recorded, and forecast weather, meaning what is expected. The same listing frames the plugin's real-time, forecast and historical weather intelligence as being for analysis and planning. This is the listing's own description of the plugin's purpose.